An observability engineer collects Claude Code telemetry through OpenTelemetry. Her dashboard pairs each tool decision with its outcome by comparing timestamps, and the pairing breaks when several calls happen close together. She would also like to chart how large the tool inputs are.

Claude Code 2.1.119, shipped April 23, 2026, added attributes that cover both needs. The `tool_result` and `tool_decision` events gained `tool_use_id`, and `tool_result` also gained `tool_input_size_bytes`.

Since both event types carry `tool_use_id`, she can join on that attribute and drop the timestamp guesswork. For the size chart she should query `tool_result` events, because `tool_input_size_bytes` was added to that event and was not listed for `tool_decision`. The developers sending telemetry need 2.1.119 or later for the attributes to appear.